**Is there a Claude command for spotting deals that have gone quiet?**

There is one for pipeline review, described on Anthropic's Claude for sales page:

```
/sales:pipeline-review
```

The command pulls the sales team's open opportunities and then flags three kinds of problem among them. The first is stalled deals, which is the case you are asking about. The other two are stage-age outliers and opportunities with missing next steps.